**Turned on in the browser, missing on the desktop**

Marcus, a freelance statistician on a Max plan, switched on Claude's science tools in his browser this morning. When he moves to the Claude desktop app, he sees no trace of them.

He is looking for the plugin for Claude Science, which is in beta. Three checks, in the desktop app or on claude.ai, cover a missing plugin. The first is reloading the page. In the Claude desktop app that means selecting **View > Reload**, which is also needed after turning on Claude Science in a browser, exactly as Marcus did.

Second, on a Pro, Max, or Ultra plan, he can go to claude.ai/science or, in the desktop app, to **Settings > Capabilities > Claude Science**. Third, he should confirm that he is signed in to the account he wants.